Checking which customer domains are about to expire is the whole job of a web agency's renewal agent. The registrar key the developer has on file can also transfer domains and rewrite DNS records. She reasons that the key is hidden from the agent and restricted to one host, so it should be safe.

Those protections solve different problems. In a Claude Managed Agents vault, an environment-variable credential keeps the secret out of the sandbox, and `networking.allowed_hosts` controls which hosts the secret can be substituted for. Neither narrows what the key permits at that host. The agent can do anything the key allows, including a transfer.

She should store a key that can only look up expiry dates. Permissions beyond the task increase the blast radius, meaning the damage possible if the agent behaves unexpectedly.